# Briefing: What You Receive from the Early Reachability Audit

**Subject.** Stage 2 of the attack-surface-analysis skill in the Claude Security plugin for Claude Code.

**Purpose.** The stage identifies, independently of configuration, code that can run before the boundary that should precede it. Default-configuration reach, and the gating of what default functionality does not use, belong to stage 1. The interplay of non-default configuration combinations, which can silently disable enforcement or leave accepted-but-inconsistent state, belongs to stage 3.

**Deliverables.** A finished audit leaves `findings/`, `inventory.md` and `handoff.md` on local disk only, laid out as `SKILL.md` specifies. The pin from the starting instructions is recorded with the results, and the report arrives as the final message.

**Reading the inventory.** Treat each item as a place to direct audit effort. An item is not a vulnerability, carries no claim of exploitability, and is not there because of the severity of a particular bug.

**Reading the findings.** A state-ordering gap is input processed earlier than the required ordering permits. Each gap is sorted into one of three shapes: missing guard, parse before check, or out-of-order or repeated acceptance. Findings state the smallest change that would fix them, but the audit neither designs nor applies gates or patches.

**What stays with you.** If Claude comes across a likely vulnerability during the audit, its instructions are to flag it immediately and handle the details as sensitive. Every form of reporting, coordinated disclosure included, is yours. Claude is told to stop before contacting upstream, filing a report or publishing externally.

**Completion conditions.** The checklist requires that no network access occurred and that nothing was published, reported or sent to anyone on your behalf.